"Automatically approve" is the mode in which the Claude in Chrome side panel starts. In this mode Claude works continuously, reviews each action for safety, and pauses to ask you when something needs your approval. It is a starting point rather than a fixed setting: if you switch to a different mode, the side panel keeps your choice for future sessions. The Claude in Chrome permissions guide covers the topic further.